Dependencies are absent from a newly created Claude Code worktree, since a worktree is a fresh checkout of the repository. Copying `node_modules` in through `.worktreeinclude` (the list of gitignored files Claude Code copies into worktrees) would mean one full copy per worktree. The better route is to let Claude install them: write the install command into `CLAUDE.md`, and Claude can run it once it is in the new checkout.